Claude Models on Google Cloud (Anthropic managed) supports OpenTelemetry tracing in the Anthropic SDK for two APIs, the Messages API and Managed Agents. Its counterpart, Claude Models on Google Cloud (Google managed), has listed support for the Messages API only. All Claude models are covered in both offerings, so the two differ in whether Managed Agents is included, not in which model you call.